Soil-sensor readings go into a farm-management app, and Claude runs code to write a cleaned-up data file. The reply mentions the file, so the Java developer has been searching the reply text for something that looks like an id. The Claude API Java SDK exposes generated files through typed result blocks on the non-beta `client.messages()` path.

For each content block in the response, the accessors are called in this order, where `r` is the tool result from the first call:

```java
block.bashCodeExecutionToolResult()          // the result, r
r.content().bashCodeExecutionResultBlock()   // the result block
.content()                                   // its items
.fileId()                                    // on each item
```

That chain is not the only place to look. The app should also check `block.codeExecutionToolResult()`. With an id in hand, `client.files().download(fileId)` downloads the file.